Forty rows of parts land in a job shop owner's inbox, arranged under column names only the customer uses, with not one drawing attached. She worries that an AI assistant will fill the gaps with plausible guesses. The customer-inquiry-intake skill in Anthropic's Claude for Manufacturing plugin has a rule for this case.

A spreadsheet with 40 line items and no drawings is one of five formats in which, according to the skill, a request for quotation (RFQ) arrives. The column headers belong to the customer. The instruction to Claude is short: "Extract what is there. Do not invent drawings that did not arrive." The extraction is limited to the spreadsheet's actual contents, and each extracted field records the file and page it came from, so the owner or her estimator can check it against the original.